**A brief stale result on `review-crew / people`**

For a short time, a dismissed approval may still be counted on a pull request, or the check may show as waiting even though a result was already posted. Anthropic's pr-review-crew CI README traces both cases to the few seconds between reading approvals and posting the check, and notes that two runs for one head can overlap, with the last to post deciding the check. The dismissed approval can count until the next review event, and the next event corrects either case. This timing belongs to the quickstart's hard gate, `gate.yml`.